When a detail should be in Claude's memory but isn't, for example after an import from another AI provider didn't retain it, it can be added by hand in two ways. One is to ask Claude in chat. The other, in the new memory experience, is to open Settings > Your Claude and select "Open" beside Claude's memory (Settings > Memory in the older Settings layout), then type into the "Tell Claude what to change" box.